**I've kicked off a batch job with Claude and I'd like my script to keep checking whether it's finished. Is it fine to hit the same endpoint over and over?**

Yes. The Claude API's Retrieve a Message Batch endpoint is idempotent, meaning that repeating the call has the same effect as making it once, and it can be used to poll for Message Batch completion. Your script sends a GET request with the batch's identifier in the path:

```
GET /v1/messages/batches/{message_batch_id}
```

Replace `{message_batch_id}` with the ID of the Message Batch that you want to check, and repeat the request until the batch has completed.